ANCOVA is the procedure that Anthropic's clinical-trial-protocol skill specifies for a continuous primary efficacy endpoint. The model has this form:

`Y = Treatment + Baseline_Value + Age + Sex + [Stratification_Factors] + Error`

Results reported from it are least squares means, the treatment effect as a difference, a 95% confidence interval, a two-sided p-value and the effect size. The skill is in the anthropics/life-sciences repository, and this model appears in subsection 9.4.2 of the protocol it generates.